**Q: Token cap, stop strings, streaming flag: what happens to each when a Text Completions request moves to Messages? Python, `anthropic` SDK.**

Each of the three is handled differently. The token cap is renamed: `max_tokens_to_sample=` becomes `max_tokens=`. The stop strings stay as they are, because `stop_sequences=` carries over under the same name. Streaming changes the method: a completion made with `stream=True` becomes a call to `client.messages.stream(...)`, and you read the text through its `text_stream`.

```python
message = client.messages.create(
    model="claude-opus-5-6",
    max_tokens=500,            # was max_tokens_to_sample=500
    stop_sequences=["END"],    # unchanged
    messages=[{"role": "user", "content": "List three colors."}],
)
```

The port is required on version 1.x of the `anthropic` Python SDK, where `client.completions.create()` no longer exists.